**Shortest Python snippet that creates a Claude workspace and gives me its ID?**

Set the `ANTHROPIC_API_KEY` environment variable to an Admin API key, then call `create` on the Admin API's workspace endpoints in the Anthropic Python SDK:

```python
import anthropic

client = anthropic.Anthropic()

workspace = client.organization.workspaces.create(name="Production")

print(f"id: {workspace.id}")
print(f"name: {workspace.name}")
```

The client picks up the key from the environment, so the constructor takes no arguments here. The returned object has `workspace.id`, which starts with `wrkspc_`, and `workspace.name`. A key scoped to one workspace can't make this call. By default an organization can have 1,000 workspaces, not counting archived ones and the default workspace, and creating one at that limit returns a `400` error with the message `Workspace limit reached`.